# Troubleshooting Claude Desktop on Windows for Claude for Government

Cowork, mentioned in several entries below, is the agentic workspace in Claude Desktop.

**Claude Desktop does not run on a device.** Check for Windows S mode. Devices in S mode cannot run the app.

**A user's install of the `.msix` fails.** Find out whether the person is a standard user. The package registers a Windows service for Cowork, so a standard user's install fails. A hands-on install requires a local administrator.

**Cowork does not start on Windows 10 or Windows Server 2022.** Look at the app version. Cowork can fail to start on these systems with versions earlier than 6.28899.6, so deploy Claude Desktop 6.28899.6 or later.

**Cowork tasks are slow or fail.** Compare the device with the planning figures: at least 8 GB of memory, and about 20 GB of free space on the drive holding `%LOCALAPPDATA%`, where the Cowork workspace lives. Less memory can make tasks slow or cause them to fail.

**Users are prompted to install Git.** Claude Desktop versions earlier than 2.9939.2 need Git for Windows for every Code session. On those versions, either install Git for the users who work in Code or turn **Code in Claude Desktop** off under Product availability. Code sessions that use a Git worktree and hooks written for Bash also need Git for Windows on later versions.

**The package is allowed, but you suspect an execution rule is interfering.** Chat conversations, Cowork tasks and Code sessions run through `claude.exe`, a separate agent helper signed by Anthropic. Where AppLocker executable rules, App Control for Business, or endpoint security software with path-based rules apply, allow the helper by publisher as well as the package.